A book-club app on Claude Fable 5.1 condenses published reviews into a paragraph for members. One member spots a critic's sentence sitting in the paragraph word for word, with nothing to show that it is borrowed.

When it summarizes documents, Claude Fable 5.1 reproduces passages without marking them as quotations more often than Claude Fable 5 does. The remedy is one complete example in the system prompt, with three parts: the user's request, a correct response, and a sentence saying why that response is correct.

```text
<example>
<user>What did reviewers think of this month's novel?</user>
<response>Both critics admired the pacing. One found the ending rushed; the other called it "quietly devastating."</response>
<rationale>CORRECT: The opinions are reworded, and the single borrowed phrase is marked as a quote.</rationale>
</example>
```